# Sign-in and organizations in the Enterprise Admin Console

The Enterprise Admin Console is Anthropic's hosted way to manage Claude Desktop 3P, where the app sends model requests to an organization's own inference provider. Anthropic creates a Claude Enterprise organization for each deployment and invites the person named as Primary Owner.

## Two separate sign-ins

A user signs in to Claude with a work account, and authenticates to the inference provider as a separate step. The **Credential kind** field on the **Connection** page sets how the provider step works. An interactive sign-in is the choice wherever the provider offers one, because it leaves no shared credential to distribute or rotate.

## What the Primary Owner decides

The Claude sign-in settings of a new organization depend on the Primary Owner's email domain. When no existing organization has verified that domain, the new organization begins with sign-in settings of its own. Two organizations with separate sign-in settings can't both verify one domain, so sharing single sign-on and verified domains requires naming the same Primary Owner.

There are two cases:

* **The domain is already verified by an existing Claude organization.** Naming that organization's Primary Owner gives the new organization the same single sign-on connection, SCIM directory, and verified domains. Nothing changes in the existing organization.
* **Several new organizations are wanted.** The Primary Owner's email domain should be verified in the first organization before the next one is requested.

## What stays separate

Shared single sign-on doesn't merge membership choices. For each organization, administrators still choose how people join it and which identity provider groups it uses.